**Q: What happens to my RFQ tracking in Claude for Manufacturing if the Open work page can't be saved?**

You still get the table, because the supplier-quote-request skill tells Claude to print it in every run's output, saved or not. When the page cannot be written, Claude is to say so in one line: *"Not saved: your Open work page couldn't be written ([reason]). Paste this table back next time and I'll pick up from it."* It must never say the event is being tracked in that case. If a later run finds no stored block and you paste no table, the skill has Claude ask which suppliers were sent what and when. It never reconstructs a send history.